Kwame writes the onboarding guide for new developers at an agency whose clients use different clouds. He needs to explain when Claude Code loads MCP (Model Context Protocol) tools at the start and when it fetches them as needed.

The environment variable `ENABLE_TOOL_SEARCH` governs this behavior, called tool search. Left unset, Claude Code defers MCP tools and loads them on demand. Setting it to `true` also defers them, with the same fallbacks. In both cases tools load upfront on models earlier than Claude Opus 4 and Claude Sonnet 4, on Google Cloud Agent Platform models earlier than Opus 4.5, Sonnet 4.5 and Haiku 4.5, and on Microsoft Foundry deployments hosted on Azure.

For a developer who wants every tool present from the first turn, Kwame documents `false`, which loads all MCP tools upfront with no deferral:

```bash
ENABLE_TOOL_SEARCH=false claude
```